`/mcp` and `claude mcp list` both show the status of Model Context Protocol (MCP) servers in Claude Code, and either is the first check when a server doesn't connect. `/mcp` runs inside a session, while `claude mcp list` runs from your shell:

```bash
claude mcp list
```

The `/mcp` panel also lets you reconnect or authenticate a server without leaving the session.